An attachment that returns 404 with no `claude_file_deleted` activity behind it may have gone with its chat. In Anthropic's Compliance API, files deleted along with a chat receive no delete activity of their own, and the record to look for is `claude_chat_deleted` on the chat. The chat can still be listed and fetched: it comes back without message content and with `deleted_at` set. Attached files usually do not survive, though exceptions exist. This state results from a user deleting the chat in claude.ai.